A game studio evaluates a Claude-driven dialogue agent and has capped each test case's total running time. Whenever the cap is hit, the script writes a score of 0 and moves on. The average now dips on some runs, and the writers are reworking prompts in response to cases that never produced any dialogue.

A timed-out attempt with no scorable output is a plumbing event and should never be scored as zero. When the per-case wall-clock ceiling fires, the eval runner writes the attempt to `errors.jsonl`, a sidecar file kept beside the results, with timeout as its failure class.

Keeping it out of `results.jsonl` matters for practical reasons. A row there would occupy the slot for that case and repetition, block the run from resuming it, and count an infrastructure problem as a model failure. The studio's average should then cover only real answers, with timeouts listed separately.